**So our team has had Inference hooks running on prompts and tool calls for a while, and someone asked what happens when a person attaches a spreadsheet. Is there any way to get uploads in front of our server too?**

There is: file checks. Inference hooks, available only to Claude Enterprise organizations, check prompts and tool calls by default, and file checks extend them to uploaded files so that your AI security server can return allow or deny verdicts on those as well. File checks are in beta, and turning them on is its own setup step.

Plan for one interaction. Failed file checks count toward the same circuit breaker as failed prompt and tool call checks, and a trip stops checks of every kind. If your server can't accept the full request size, lower **Largest file size (MB)**.